**Claude Code agent that can look at files but not touch them. What does the file look like?**

Create `.claude/agents/ReadOnly.md`. The settings go in frontmatter, the block between two `---` lines at the top, and the prompt follows it:

```
---
name: ReadOnly
description: Read-only agent restricted to the Read tool only
color: blue
tools: Read
---

You are a read-only agent that cannot edit files or run bash.
```

The `tools: Read` line restricts the agent to the Read tool, while `name`, `description` and `color` identify it. The sentence under the frontmatter is the agent's prompt. To run Claude Code with this agent, start it with `claude --agent=ReadOnly`.